A statistics teacher, Oren, is building a homework helper and wants its numbers to be computed by actual code that students can inspect, without running a Python environment of his own. The code execution server tool on Claude Platform has Claude write Python and run it in a sandbox that Anthropic operates. In the Anthropic Python SDK he passes the tool with type `code_execution_20260120` and name `code_execution`:

```python
import anthropic

client = anthropic.Anthropic()
code_response = client.messages.create(
    model="claude-opus-5",
    max_tokens=1024,
    tools=[{"type": "code_execution_20260120", "name": "code_execution"}],
    messages=[
        {"role": "user", "content": "Calculate the mean and standard deviation of [1, 2, 3, 4, 5, 6, 7, 8, 9, 10]"}
    ],
)
```

The single response from `claude-opus-5` holds three things Oren can display: the Python that Claude wrote, the stdout from the sandbox that ran it, and a final text answer.